# Questions and Answers: Setting Up and Sequencing the Zoom Video SDK UI Toolkit

These answers follow the `ui-toolkit/web` skill in the partner-built Zoom plugin of anthropics/knowledge-work-plugins. The Zoom Video SDK UI Toolkit is a library that renders a prebuilt video conferencing interface on the web.

**What does an app import?**

The skill's minimal working example opens with two statements, one for the library and one for its stylesheet:

```javascript
import uitoolkit from "@zoom/videosdk-zoom-ui-toolkit";
import "@zoom/videosdk-ui-toolkit/dist/videosdk-zoom-ui-toolkit.css";
```

**Can the CSS import be left out?**

No. Among the skill's must-remember rules is an instruction to import the CSS file in every case.

**Will React 17 or React 19 do?**

The same rules say to always use React 18 and explicitly exclude 17 and 19. Elsewhere, the skill notes that React support depends on the toolkit version, so the installed package's peer dependencies should be checked.

**When may individual components be shown?**

Only after `joinSession`, the method that starts a video session. Calling components ahead of it is listed as a "Never" rule, and the component methods include `showUsersComponent()` for the participants list and `showSettingsComponent()` for the settings panel.

**At what point should a learner start using components?**

The skill's learning path places Component Mode at the Intermediate level, next to event listeners, theme customization, virtual backgrounds and framework integration. Before that, the Beginner level has the learner read the SKILL.md overview, follow Quick Start - Composite (the full interface in one container), generate a JWT token on the server, join a first session and explore the features. The Advanced level covers the underlying Video SDK, quality statistics, edge cases, custom layouts and a production-ready app.